Connecting a work or school Microsoft account to Claude involves a small group of permissions for sign-in and identity. Maintaining access to data is covered by `offline_access`, viewing the email address by `email`, and viewing basic profile information by `profile`. Signing in with an organizational account uses `openid`, while signing in and reading the user profile uses `User.Read`. These five make up the basic access set that the Microsoft 365 connector requests at authentication.